Choosing an effort level on a phone or at claude.ai/code started taking effect in terminal-, Desktop- and VS Code-hosted Claude Code sessions with version 2.1.234, released August 17, 2026; each session also published its effort level to connected clients. For sessions launched from Claude Code Desktop or VS Code, permission mode changes reached both phones and claude.ai/code, and model changes reached claude.ai/code. All of these changes belonged to Remote Control, the feature connecting those clients to a session.